`/litigation-legal:customize`, from the litigation-legal plugin in Anthropic's claude-for-legal repository, has Claude present the user's practice profile as a "customizable map". The contents are grouped, and each group carries a one-line summary of its current value. There are ten groups: company / who you are, practice role, side, risk calibration, landscape, house style, severity vocabulary map, people, workflow and integrations. Claude then asks what the user would like to adjust.